Duplicate version values on an outgoing request point to an interceptor carried over unchanged from v2 of the Claude API Java SDK. If the interceptor calls `putHeader("anthropic-version", version)`, the SDK release for API version `2026-10-21` keeps the default value that the client placed there earlier and appends yours beside it. To have the interceptor's choice take the place of the default, rebuild the request with `replaceHeaders`:

```java
request.toBuilder().replaceHeaders("anthropic-version", version).build();
```